Anthropic's announcement of Claude Mythos 5 in Claude Security, published on August 21, 2026, included news of a fund as well as the model's public beta. The company said it was launching a $35M fund, and it gave the fund's purpose as helping to secure open-source software. Its wording was: "We're also launching a $35M fund to help secure open-source software."